"Was my task lost, or does it just not exist yet?" is a question an MCP client could only probe with speculative `tasks/get` polling if creation were loosely consistent. Removing that ambiguity makes clients simpler and eliminates undefined behavior, though distributed systems that did not already behave this way take on extra latency. The Model Context Protocol Tasks Extension design in SEP-2663 (created 2026-04-27; Final, preserved as a historical record) makes that trade by requiring strongly consistent task creation.